**XML tags in Claude prompts**

XML tags are paired markers, such as `<docs>` and `</docs>`, placed around a piece of text in a prompt for Claude. They are a simple way to give a prompt structure and clarity. The need arises with content-heavy prompts, where Claude can sometimes struggle to work out which pieces of text belong together or what a given section is supposed to represent. Tags help especially when a prompt is built by interpolation, meaning that large amounts of data are inserted into a prompt template before it is sent to Claude.